**Limits of the binder-gauntlet PD-L1 sample**

The PD-L1 sample in binder-gauntlet (GitHub repository anthropics/life-sciences) leaves four kinds of target uncovered: a multi-domain or flexible target, a target with no complex structure to argue a binding site from, a membrane-proximal or glycan-shielded face, and a target that the structure predictors have rarely seen. Its README states that "All of those are harder, and most real targets are at least one of them."